An orchestra librarian presses a "Continue" button about forty times to get one concert's parts assigned in a desktop music-library program. The developer added that button because each Claude reply looked like the end of an exchange.

The computer use tool (`computer_toolset_20260801` on the Messages API) works through an agent loop: two steps that repeat without user input. First, the application runs Claude's tool calls in order and sends back a `user` message with one `tool_result` for each `tool_use` block. Second, Claude analyzes those results to determine whether more actions are needed.

With a model such as `claude-opus-5-6`, the response shows which way it went. Another `stop_reason` of `tool_use` means more actions must be run, so the code repeats the first step by itself. A text response to the user ends the task. The librarian is needed only where the application asks for confirmation of consequential actions.